Copy and download-as-JSON are the two export actions on the transcript in the Console session viewer for Claude Managed Agents, which Developers and Admins can open. An active filter carries over, so the export is filtered whenever the transcript is. The transcript itself is grouped by model request and shows thinking, tool calls together with their inputs and results, and streaming text.